A Meeting SDK MVP, meaning a minimum viable Zoom Meeting SDK integration, has two required parts according to the Meeting SDK 5-Minute Preflight Runbook in the partner-built Zoom plugin of Anthropic's knowledge-work-plugins repository. The first is a signature endpoint. The second is a frontend join made through `ZoomMtg` or `ZoomMtgEmbedded`, the entry points for Web Client View and Web Component View respectively.